A Tres Finance commit, the job that pulls on-chain data for onboarded wallets, is safe to re-run on the same wallet. Tres deduplicates transactions by their on-chain identifier, so a repeated run does not record the same transaction twice. The `tres-data-collection-commit` skill in the TRES Finance plugin for Claude Code lists this property among its important notes, under the label "Idempotency".